**Before reusing an admin token for a small job**

An administrator token is often the quickest thing to hand over, even when the job is only to update one project's records. Should the agent act in a way nobody anticipated, everything that token can reach is exposed to the mistake, because a Claude Managed Agents (beta) agent is able to do anything its key permits. Issuing a key limited to the task's needs and storing that one in the vault (the credential store) keeps the blast radius small. This practice is minimal key scoping.